**Listing, creating and editing RelativityOne clients and matters**

To list, create or edit matters in RelativityOne from Claude, there are three tools: `relone_list_matters`, `relone_create_matter` and `relone_edit_matter`. Clients get a parallel set, made up of `relone_list_clients`, `relone_create_client` and `relone_edit_client`. All six come with the Relativity plugin, which is listed in the Claude marketplace at claude.com/marketplace/plugins/relativity and is added with "Add to Claude".